A solutions consultant has the customer-facing travel demo running, but the client on the call manages staff and wants to see the back-office screen. He also needs to know which address to open.

In the `anthropics/commerce-agents` repository, `scripts/run_demo.py` starts a vertical's storefront by default. Adding `--merchant` starts the portal, the staff-facing surface, instead, and `--all` starts both.

```bash
python scripts/run_demo.py travel --merchant
python scripts/run_demo.py travel --all
```

Each of the four verticals, the repository's example businesses, has its own pair of ports:

| Vertical | Storefront | Portal |
|---|---|---|
| `retail` | :3000 | :3100 |
| `travel` | :3001 | :3101 |
| `telecom` | :3002 | :3102 |
| `entertainment` | :3003 | :3103 |

For his call, the travel portal is on port 3101, and that vertical's README lists prompts to try on both surfaces.